A music school's React Native app already lets pupils enter Zoom lessons. Now the teachers want to open lessons from the app as hosts, and Andre, the developer, wonders whether the same credentials will do.

The two flows use different inputs, according to the `zoom-meeting-sdk-react-native` skill in the partner-built Zoom plugin (Anthropic's repository anthropics/knowledge-work-plugins). In the Zoom Meeting SDK for React Native, the join pattern uses a JWT, a `meetingNumber` and a password. The host start flow is ZAK-based, and the skill says: "For host start flow, pass `zoomAccessToken` (ZAK)." The ZAK is the token supplied under that name.

Andre therefore keeps `joinMeeting(config)` for pupils and uses `startMeeting(config)` with `zoomAccessToken` for teachers. The patterns are in `examples/join-meeting-pattern.md` and `examples/start-meeting-pattern.md`. The skill also says to keep JWT generation on the backend.